**Q: Does `/demand-intake` in litigation-legal ask every question every time? I assumed it was a fixed questionnaire.**

No, the intake is adaptive. In the litigation-legal plugin of Anthropic's claude-for-legal repository, the demand-intake skill always asks eight core questions, but it adds a second group, the strategic block, only under certain conditions. That block appears if the demand is material under the skill's heuristics or if the user passes the `--full` flag. With `--full`, the complete intake runs regardless of the materiality heuristics, an option the skill describes as being "for counsel who wants thorough every time." Counsel who prefer a fixed, complete questionnaire can get one by always adding that flag.